**Q: How do I switch off Remote Control in Claude Code? Does it take an admin?**

Use the `disableRemoteControl` setting, which turns off Claude Code's Remote Control feature. It doesn't take an admin, because the key's scope is `Any file`. You can place it in your user settings at `~/.claude/settings.json`, in a project's `.claude/settings.json`, or in `.claude/settings.local.json`. An organization that wants Remote Control off can also put `disableRemoteControl` in the managed settings it deploys, since managed settings are the fourth location that `Any file` covers.